Andy Fang, co-founder and CTO of DoorDash, told Boris Cherny in their Office Hours interview that he saw value in "raising the floor" with AI, meaning lifting productivity for everyone. Making everybody even 10% more productive, he said, would be huge at a company of DoorDash's scale. He qualified this by saying that for knowledge work, a lot of exploration remained to be done around domain-specific workflows.